**Quick check on my mental model: when we add our own OpenTelemetry endpoint for Office agents, we get a copy of the spans and Anthropic keeps getting the originals, yes?**

No. Once a custom OpenTelemetry endpoint is configured for Office agents, telemetry goes exclusively to your organization's collector. Spans, the records of each step in a user turn, aren't dual-sent to Anthropic. This holds for Claude Enterprise organizations and for direct-provider deployments on Amazon Bedrock, Google Vertex AI, or a gateway.

Metrics are a separate case. They aren't sent to custom collectors, and the `office_agent.*` counter namespace routes to Anthropic only. Each counter increment also shows up as a span event in the traces your collector receives.